Rafael, a designer supporting a Model Context Protocol (MCP) server team, exported one bitmap logo that works at two dimensions and one vector logo. The team had planned to hint at dimensions through file names.

MCP proposal SEP-973 (created 2025-07-15, status Final) gives each icon an optional `sizes` property for this. It is a string listing one or more sizes at which the icon can be used, such as "48x48", "48x48 96x96", or "any" for scalable formats like SVG:

```typescript
const icons: Icon[] = [
  { src: "https://example.com/logo.png", sizes: "48x48 96x96" },
  { src: "https://example.com/logo.svg", sizes: "any" },
];
```

If `sizes` is not provided, the client should assume the icon can be used at any size, so Rafael states it on the bitmap. The current MCP specification takes precedence over the proposal's string format if it has since changed.